**Timeline: dates from July and August 2026 that change what works on the Claude Platform**

**July 2, 2026.** The `agent-memory-2026-07-22` beta header arrives for Claude Managed Agents memory stores. It changes how `GET /v1/memory_stores/{memory_store_id}/memories` lists memories. A page cursor, the value a client passes to fetch a further page, cannot cross the boundary: one issued without the header is not valid with it. An application that adopts the header restarts its listing at the first page.

**July 10, 2026.** The Dreams research preview begins supporting two more models, Claude Fable 5 and Claude Sonnet 5.

**July 17, 2026.** Anthropic announces the sunset of the legacy Workbench in the Claude Console, found at platform.claude.com/workbench. Saved prompts, variables and evals have no support in the updated version at platform.claude.com/playground. Users are told that they can export what they want to keep from the banner and under **Organizational Settings**.

**July 22, 2026.** The older `managed-agents-2026-04-01` header adopts the same memory list behavior as `agent-memory-2026-07-22`. Staying on the older header does not preserve the previous listing behavior past this date.

**August 17, 2026.** This is the announced end of access to the legacy Workbench. It is also the retirement date of the experimental prompt tools APIs: `/v1/experimental/generate_prompt` for generating prompts, `/v1/experimental/improve_prompt` for improving them, and `/v1/experimental/templatize_prompt` for turning them into templates. After removal, each of these endpoints answers with an error.

**August 18, 2026.** Workbench becomes playground in the Claude Console. Playground supports every Messages API parameter and shows the full SDK request and the API response for each run.